Weeks ago, Henrik set up room booking tools called `rooms` in Claude Code for all his own projects. His team has since committed a shared setup with the same name to the repository. He can't tell which one Claude is using, or whether both are running.

Each entry is an MCP server, a program that gives Claude tools, saved at a scope. Henrik's is at user scope in `~/.claude.json`, and the team's is at project scope in `.mcp.json`. When scopes share a name, Claude Code uses only one entry, in this order: local (one person, one project), project, user.

Approval adds a condition. In an interactive session inside the repository, the team's `rooms` entry wins only once Henrik approves it. Until then, Claude Code uses his own user entry.